**Q: Firewall rules for Claude Desktop on 3P: per URL path or per host? Which port?**

Per host. For Claude Desktop on third-party (3P), allowlist HTTPS traffic on the perimeter firewall by hostname (SNI). Path-level rules aren't required, so an entry for `downloads.claude.ai` needs no list of paths under it.

Hosts that Anthropic names outright, with `downloads.claude.ai` as one example, use HTTPS on port 443 unless their entry says otherwise. Plugin updates over SSH are one such exception. URLs that you configure yourself, such as `inferenceGatewayBaseUrl`, are a separate case, because the URL can name a different port.